**Q: Every webhook endpoint lives in a workspace, right? So why do some creation events in the Claude Compliance API feed arrive without a workspace ID?**

Not every endpoint belongs to a workspace. An organization webhook endpoint belongs to the organization itself.

In the `platform_webhook_endpoint_created` activity returned by `GET /v1/compliance/activities`, `workspace_id` is the tagged ID of the workspace the endpoint belongs to, for example "wrkspc_01HX...". The field is omitted when no workspace was recorded, and an organization webhook endpoint is one such case. Its type is an optional string or null, so have your parser accept an activity without a value for it. When you need an identifier for the endpoint regardless of where it belongs, use `webhook_endpoint_id`, which looks like "wep_01HX...".